**Q: A colleague told me every call through `@anthropic-ai/google-cloud-sdk` needs a workspace id. My TypeScript script only hits organization endpoints. Do I still need one?**

Not for those routes. The `workspaceId` option of the `AnthropicGoogleCloud` client takes a value like `wrkspc_...` and can also come from the environment variable `ANTHROPIC_GOOGLE_CLOUD_WORKSPACE_ID`. It is required when the client derives the base URL itself, with an exception for three organization-level routes that need no workspace id:

- `/v1/organizations/*`
- `/v1/compliance/*`
- `/v1/user_profiles`

Your colleague is right about other calls to Claude Models on Google Cloud (Anthropic managed) on a derived base URL, such as `client.messages.create`. For those, set the option or the variable.